**Q: I set `availableModels` for our team in Claude Code, but someone picked "Default" in `/model` and ended up on a model that isn't on my list. Is the allowlist broken?**

It's behaving as designed. `availableModels` restricts which named models people can switch to, but with the default prefix matching it can leave the Default option untouched. Default then keeps resolving to the runtime default model for that person's account, even when your list doesn't include that model.

If the runtime default is a model you meant to restrict, you have two fixes. You can set `enforceAvailableModels` as well, which extends the allowlist to the Default option. Or you can block that particular model, for example with the `deniedModels` managed setting, which requires Claude Code v2.1.283 or later.